`orgPluginSettings` is a Claude Desktop setting that the Claude apps gateway serves in array form. Claude Desktop releases before 1.15200.0 ignore that array form, and as a result they enforce no plugin tool policy. If a gateway policy's `desktop` block in `gateway.yaml` depends on `orgPluginSettings`, update Claude Desktop on members' machines to 1.15200.0 or later before relying on it.